Stopping an agent would be slow if the stop signal had to wait behind every unprocessed message. Claude Managed Agents (beta) processes user events from a server-side queue in order, yet it has one event that overtakes pending user messages and forces the session to `idle`. That event is `user.interrupt`. The exception is a session paused at its budget, which accepts the event without acting on it.